Marek Chanda already has a workflow skeleton for his mobile app's backend repository and needs the actual steps that fetch the code and review it for vulnerabilities. The Quick Start of the claude-code-security-review GitHub Action, published in Anthropic's repository, uses two steps:

```yaml
steps:
  - uses: actions/checkout@v4
    with:
      ref: ${{ github.event.pull_request.head.sha || github.sha }}
      fetch-depth: 2

  - uses: anthropics/claude-code-security-review@main
    with:
      comment-pr: true
      claude-api-key: ${{ secrets.CLAUDE_API_KEY }}
```

The first step checks out the pull request's head commit, falling back to `github.sha`, with `fetch-depth` set to 2. The second runs the reviewer from the `main` branch. Setting `comment-pr: true` makes it post findings on the pull request, and the API key is read from a repository secret named `CLAUDE_API_KEY`, which Marek has to create.